**Hi all, PHP shop here, and most Claude examples seem to skip us. Can we wire our own MCP client into Claude without hand-building arrays?**

Yes. The Anthropic PHP SDK has client-side MCP helpers that convert Model Context Protocol (MCP) types to Claude API types, and they use the official MCP PHP SDK, `mcp/sdk`. One Composer command installs what you need:

```bash
composer require "anthropic-ai/sdk" "guzzlehttp/guzzle:^7" "mcp/sdk"
```

For tools, call `BetaMcp::tools($tools, $mcp)` and use the result with `$client->beta->messages->toolRunner()`. A prompt message goes through `BetaMcp::message($message)`. For a resource, choose `BetaMcp::resourceToContent($resource)` when you want a content block in a message, or `BetaMcp::resourceToFile($resource)` when you want a file object to upload.